After an incident, a monitoring engineer wants a new alert but doesn't want vague advice, and he is wary of software editing his existing rules. The `ONCALL.md` policy in Anthropic's On-Call Kit addresses both concerns. Alert-rule proposals must be paste-ready, as monitor JSON, Terraform, PromQL or UI steps for the team's alerting tool, and never prose.

The default install mode is "human installs": Claude drafts, a human pastes, and the kit stays fully read-only. His team can opt in to the alert-editor extension. Claude may then create new rules, each after per-rule approval in the channel. The extension is additive only, so Claude never modifies, deletes or silences an existing rule. Every write is logged to `lessons.md`, and the credential is noted in `STACK.md`, the file that maps capabilities to the team's tools.